**Configuring a Zoom RTMS bot for cost-sensitive batch work**

Cost-sensitive batch processing of Zoom Real-Time Media Streams (RTMS) gets fewer retries and longer waits than the defaults. Compared with those defaults, connection attempts fall from 5 to 3, the retry delay grows from 5s to 10s, reconnect attempts fall from 3 to 2, the reconnect base delay grows from 2s to 5s, and keep-alive pings go out every 15s instead of every 5s. The partner-built Zoom plugin for Claude calls this the "conservative" configuration in its RTMS bot example.

```bash
# Cost-sensitive batch processing (conservative)
export RTMS_CONNECTION_MAX_ATTEMPTS=3
export RTMS_CONNECTION_RETRY_DELAY_MS=10000
export RTMS_RECONNECT_MAX_ATTEMPTS=2
export RTMS_RECONNECT_BASE_DELAY_MS=5000
export RTMS_KEEPALIVE_INTERVAL_MS=15000
```